**Q: Claude's answers are longer than I need and output is what I'm paying for. Do I just crank `max_tokens` down?**

Use `max_tokens` as a backstop rather than the main control. When long visible responses drive your Claude API cost, the primary lever is to specify the output shape with an example, so the prompt shows the form you want back. Then set `max_tokens` behind that as an upper limit. For cases that can finish early, add a stop-sequence sentinel, which is a marker string that ends generation once the model writes it. Check the tighter constraints against your eval, since output management costs quality when it is overshot.